**What comes back? Return values in TypeScript, Go and Ruby**

Running the beta tool runner in Anthropic's SDKs to completion means letting it execute the tools that Claude requests until Claude sends a message without a tool use. An iteration limit can end the run sooner, but only if you set one: `max_iterations`, spelled `MaxIterations` in Go. What the caller receives at the end differs by language.

**TypeScript: one message, from awaiting the runner.** The object returned by `client.beta.messages.toolRunner({...})` is awaited directly.

```typescript
const finalMessage = await runner;
for (const block of finalMessage.content) {
  if (block.type === "text") {
    console.log(block.text);
  }
}
```

**Go: one message and an error.** `client.Beta.Messages.NewToolRunner` takes the `[]anthropic.BetaTool` slice first and `anthropic.BetaToolRunnerParams` second. The request fields sit one level deeper, in `BetaMessageNewParams`.

```go
runner := client.Beta.Messages.NewToolRunner(
	[]anthropic.BetaTool{getWeather, calculateSum},
	anthropic.BetaToolRunnerParams{
		BetaMessageNewParams: anthropic.BetaMessageNewParams{
			Model:     anthropic.ModelClaudeOpus5_6,
			MaxTokens: 1024,
			Messages: []anthropic.BetaMessageParam{
				anthropic.NewBetaUserMessage(anthropic.NewBetaTextBlock(
					"What's the weather like in Nairobi?",
				)),
			},
		},
	},
)

finalMessage, err := runner.RunToCompletion(ctx)
if err != nil {
	log.Fatal(err)
}
```

**Ruby: every message.** For a runner built with `client.beta.messages.tool_runner(...)`, the method `run_until_finished` hands back all of the messages.

```ruby
all_messages = runner.run_until_finished
all_messages.each { |msg| puts msg.content }
```

Ruby's result is a collection, so code that treats it as a single message is wrong. Go's `RunToCompletion(ctx)`, Python's `until_done()`, PHP's `runUntilDone()` and C#'s `RunUntilDoneAsync()` each give just the final message.